**Q: Claude plugin version history via API. How? Also need the latest one only.**

Two beta endpoints in the Claude API cover this:

```
GET /v1/organizations/plugins/{plugin_id}/versions
GET /v1/organizations/plugins/{plugin_id}/versions/{version}
```

List Plugin Versions, the first request, lists a Plugin's versions with the newest first, which gives you the history. Get Plugin Version, the second request, retrieves a single version. It can return one version of the Plugin by that version's ID, or it can return the Plugin's newest version, so it handles your second need as well. Both paths identify the Plugin through `{plugin_id}`.